An operations manager wants to send a branded deck-building package to a second office and have it arrive complete, with no missing template and no instructions stored elsewhere. Skills generated by ppt-template-creator, from the financial-analysis plugin in Anthropic's anthropics/financial-services repository, follow two rules that address this. The .pptx file must always be bundled in the skill's `assets/` folder. The SKILL.md must be self-contained, with all instructions embedded and no external references, and it needs no reference to the ppt-template-creator meta skill that produced it. The resulting structure is small, with `[company]` replaced by the firm's name:

```
[company]-ppt-template/
├── SKILL.md
└── assets/
    └── template.pptx
```